Code that parses results from `/v1/organizations/usage_report/claude_code`, the Claude Code Analytics API endpoint, needs three things from the top level of the JSON: the records, a signal about remaining pages, and a cursor. Records arrive in an array called `data`. The true-or-false signal is `has_more`, and the cursor is `next_page`. In Anthropic's example response with nothing left to fetch, those last two read `"has_more": false` and `"next_page": null`.